**Skeptic here. If you throw out the SWE-bench Pro problems that Claude models may have seen in training, how far do Anthropic's cost numbers move?**

Score gaps moved by under 2 points, and no cost ratio shifted by more than 11% of its value. Models can reproduce parts of a public benchmark's tasks from training, which is called recall. A model judge found strong signs of it on some problems, and Anthropic removed those and recounted its comparisons for prompt caching, model choice, effort, model upgrades and re-running failures at higher effort.

Each comparison pointed the same way afterward, and results that had been ties remained ties. The check has a limit: models might have seen the unflagged problems too, so an effect of recall isn't ruled out.